**Q: Our Managed Agents sessions run through Claude Platform on AWS. I figured I'd still hit api.anthropic.com to read their events. Is that the right host?**

Claude Platform on AWS has its own host. To list the events of a Claude Managed Agents session (beta) there, send a GET request to:

```
https://aws-external-anthropic.$AWS_REGION.api.aws/v1/sessions/$SESSION_ID/events
```

The AWS region is part of the hostname, sitting between `aws-external-anthropic.` and `.api.aws`, so substitute your region for `$AWS_REGION`. The path after the host, `/v1/sessions/{session_id}/events`, matches the List Events path on the Claude API. Along with the new host, the AWS request uses SigV4 signing with AWS credentials and an `anthropic-workspace-id` header. It still sends `anthropic-version: 2026-10-21` and `anthropic-beta: managed-agents-2026-04-01`.